Logging prompts but not responses in Claude Code's OpenTelemetry events takes two settings, because response logging follows the prompt setting when its own variable is unset:

```bash
export OTEL_LOG_USER_PROMPTS=1
export OTEL_LOG_ASSISTANT_RESPONSES=0
```

Under detailed beta tracing, this pair still leaves model output in `response.model_output` on the `claude_code.llm_request` span, which `OTEL_LOG_USER_PROMPTS` controls. By default, Claude Code keeps only a response's length. To export the text itself to your own endpoint (Anthropic never receives it), set `OTEL_LOG_ASSISTANT_RESPONSES` to `1`.